Prompt caching reads are priced as a share of a model's base input price, and that share varies. It is 2.5% on Claude Fable 5.2, Claude Mythos 5.2, Claude Fable 5.1, and Claude Mythos 5.1. On Claude Opus 5.6, Claude Opus 5.5, Claude Sonnet 5.6, and Claude Sonnet 5.5 it is 5%. Other models are charged 10%.